Reading messages, projects or other user data from the Claude Compliance API calls for a key made in claude.ai: a Compliance Access Key (`sk-ant-api01-...`) with `read:compliance_user_data` selected at creation. The Admin keys page in the Claude Console is the wrong place to get one, since the Console Admin API keys it produces (`sk-ant-admin01-...`) cannot carry that scope. If the goal was really just the Activity Feed, send the Admin API key here:

```text
GET /v1/compliance/activities
```

That call works only for Admin API keys created while the Compliance API was enabled for the organization.